A ski-resort lift-status assistant on Claude Sonnet 5.5 should reply without deliberating. Sending `thinking: {type: "disabled"}` earns a 400 that starts `To turn thinking off on this model, send "thinking": {"type": "between_tools"}`.

The message names the fix. On Claude Sonnet 5.5, thinking is turned off like this:

```json
"thinking": { "type": "between_tools" },
"output_config": { "effort": "high" }
```

Three conditions apply. Effort must be `high` or below, since `xhigh` and `max` produce a 400. No other field may appear inside `thinking`. Effort may not be changed per message. Claude Sonnet 5.5 is also the only model that accepts `between_tools`; any other model returns a 400 for it, and there the `thinking` parameter is omitted.

If those limits do not suit the assistant, the alternative is keeping thinking on at a lower effort.